An engineer writing a command-line assistant for warehouse stock checks loops once over what the SDK hands back and expects pieces of text. Each item turns out to be a whole stream, and nothing prints.

That is how the beta tool runner in the Claude TypeScript SDK works when it is created with `client.beta.messages.toolRunner({ ..., stream: true })`. The runner executes Claude's tool calls over several iterations, so it needs two nested loops. The outer loop yields one stream per iteration, and the inner loop yields the events of that stream.

```typescript
for await (const messageStream of runner) {
  for await (const event of messageStream) {
    if (event.type === "content_block_delta" && event.delta.type === "text_delta") {
      process.stdout.write(event.delta.text);
    }
  }
  const message = await messageStream.finalMessage();
}
```

Once the inner loop ends, `finalMessage()` returns the completed message for that turn, including its `content` and `stop_reason`.